# How to Find the Specifications for MCP Authorization Extensions

Developers who want to add an authorization extension to a Model Context Protocol (MCP) client or server can locate the official material in four steps.

**1. Open the repository.** The official MCP authorization extensions live on GitHub in `modelcontextprotocol/ext-auth`:

```
https://github.com/modelcontextprotocol/ext-auth
```

The repository contains three kinds of material: source code, specifications and reference implementations.

**2. Decide which extension you are implementing.** Two are available:

- **OAuth Client Credentials**, for machine-to-machine authentication with no user interaction.
- **Enterprise-Managed Authorization**, for employee access through an organization's identity provider (IdP).

If your only scenario is a user interactively approving access, you can stop here, because the core MCP specification handles that without any extension.

**3. Read the specification.** Both extensions are specified in the same place, the `specification/stable` directory on the `main` branch:

```
https://github.com/modelcontextprotocol/ext-auth/tree/main/specification/stable
```

**4. Study the reference implementations.** They sit in the same repository as the specifications, so you can read working code alongside the written requirements as you build your own client or server.

Keep in mind while implementing that these are extensions to MCP, separate from the core specification. An MCP client has to support OAuth Client Credentials or Enterprise-Managed Authorization explicitly before either can be used, because they are never active by default and support differs between clients.